**Q: Where do instrument settings like wavelength and flow rate go in Allotrope Simple Model JSON?**

They must go inside `device control aggregate document`, which contains a `device control document` array. That rule for Allotrope Simple Model (ASM) output comes from the field classification guide of the instrument-data-to-allotrope skill in Anthropic's Bio-Research plugin. The fields it lists as belonging there are `device type`, `device identifier`, `detector wavelength setting`, `compartment temperature`, `sample volume setting` and `flow rate`. The guide's correct example, for a liquid handler, shows the shape:

```json
{
  "measurement identifier": "TEST_001",
  "device control aggregate document": {
    "device control document": [{
      "device type": "liquid handler",
      "device identifier": "Pod1"
    }]
  },
  "aspiration volume": {"value": 26, "unit": "μL"}
}
```